Moving a Claude Managed Agents workload with async tools (beta) onto Claude Platform on AWS can require a different model. Async tools let the agent respond while tool calls run, and they support 14 models on the Claude API and Claude Models on Google Cloud (Anthropic managed), but 11 on Claude Platform on AWS. The three missing from the AWS list belong to a single family: Claude Mythos 5, Claude Mythos 5.1, and Claude Mythos 5.2.